`bootstrapHeaders` is a configuration key for Claude Desktop on third-party (3P) deployments, shown in the app as "Bootstrap request headers" and available since version 1.32885.1. Its value is an object that maps header names to header values. Claude Desktop sends those HTTP headers each time it fetches settings from the bootstrap server, the HTTPS endpoint set in `bootstrapUrl`. Use this key instead of embedding `user:pass@` in the URL. Diagnostics and telemetry mask the header values. The key is MDM only, so it belongs in an MDM profile or the local configuration file.